Using `ant apply` (`ant` CLI 1.30.0 or later) follows a short loop. Describe each Claude API resource in a file, run the command, and approve the plan it displays. Afterwards, commit `claude-lock.json`, the lockfile the command writes. That commit is what lets the following run update the same resources instead of making new ones. Later changes take the same route: edit the file and run `ant apply` once more, and the plan lists an update where it first listed a create.